**Keeping a coding agent's run under five dollars**

An engineer hands a repository task to an agent on Claude Managed Agents and wants that session to cost five dollars at most. Lowering effort or picking a cheaper model may reduce the bill, but neither sets a maximum. The control that does set one is the session budget, a hard cap in dollars that applies to the individual session. Because budget amounts are expressed in cents, the engineer enters "500" to get a $5 ceiling.